Nkechi keeps the books for a community health clinic. She needs to enter a new gift, remove one that was entered twice, total up how many there are, and look at a deposit and an invoice. She wants to see whether specific tools exist for these steps before she connects anything.

The Chariot plugin for Claude publishes a list of its tools. Four of them concern donations directly: `create_donation`, `get_donation`, `delete_donation` and `count_donations`. The list also includes `get_deposit` and `get_invoice`, which fit the plugin's stated ability to read deposits and invoices. Two more tools on the list are `create_payment_source` and `get_dafpay_components`. Going by the names, Nkechi's new gift, duplicate, count, deposit and invoice each have a matching tool once the clinic's Chariot account is connected.